Kofi installed Claude Code some time ago, and a coworker just told him it can scan a project for vulnerabilities. Unsure how current his copy is, he considers uninstalling it and starting over.

A reinstall is not called for. To begin using the `/security-review` command, which runs an on-demand security analysis, Claude Code should be on its latest version. Claude Code keeps itself up to date automatically so that users have the newest features and security fixes. Kofi can also trigger a manual update:

```
claude update
```

After that, he starts a session by running `claude` in his project directory and enters the command there:

```
/security-review
```

Claude then analyzes the codebase, identifies potential security concerns, and explains each issue in detail.